# Questions about custom headers in version 1 of the Anthropic Python SDK

**Does the casing of a header name matter?**
No. HTTP treats header names as case-insensitive, and version 1 does the same everywhere it merges headers: `default_headers`, `extra_headers`, `with_options(default_headers=...)` and the `ANTHROPIC_CUSTOM_HEADERS` environment variable. An entry in any of them replaces an existing header of the same name, however either one is capitalised.

**Can that override a header the SDK adds on its own?**
Yes. A client created with `default_headers={"USER-AGENT": "my-app/1.0"}` sends `USER-AGENT: my-app/1.0` alone. Under `0.x` the request carried that line plus the SDK's `User-Agent: Anthropic/Python ...`.

**How is a header removed altogether?**
Give it the value `omit`, imported from the `anthropic` package. The match ignores case here too:

```python
from anthropic import Anthropic, omit

client = Anthropic(default_headers={"USER-AGENT": "my-app/1.0"})
client.messages.create(..., extra_headers={"X-Stainless-Timeout": omit})
```

This request goes out without `x-stainless-timeout`. Earlier versions still sent the header for the same code.

**What if my code used two spellings of one name to get two header lines?**
That stopped working, because one spelling now replaces the other. Join the values with a comma and send them as a single header value.

**May a header value be `bytes`?**
Not in version 1, where it raises an error. The type annotations never permitted `bytes`, but `0.x` accepted it at runtime. Convert the value first:

```python
client.messages.create(..., extra_headers={"X-Signature": signature_bytes.decode()})
```